# Briefing: common issues named by the accessibility-review skill

**Subject.** The accessibility-review skill, part of the Design plugin in Anthropic's knowledge-work-plugins repository, audits designs and pages against the WCAG 2.1 AA accessibility standard.

**What it lists as common.** The skill names eight issues:

1. Insufficient color contrast
2. Missing form labels
3. No keyboard access to interactive elements
4. Missing alt text on meaningful images
5. Focus traps in modals
6. Missing ARIA landmarks
7. Auto-playing media without controls
8. Time limits without extension options

**How criteria are organized.** The skill's quick reference files WCAG criteria under Perceivable, Operable, Understandable and Robust. The last two groups are the shortest. Understandable holds three criteria: 3.2.1 requires that elements be predictable on focus, with no unexpected changes; 3.3.1 is error identification, in which the error is described; and 3.3.2 requires labels or instructions for inputs. Robust holds only 4.1.2, under which all UI components have a name, role and value. Missing form labels, the second item on the list above, concerns the same subject as 3.3.2.

**Where findings can go.** If a project tracker is connected, the skill instructs Claude to open one ticket per accessibility finding and to include the severity and the WCAG criterion in it. Claude is also told to link findings to accessibility remediation epics that already exist in the tracker. Both instructions are conditional on that connector being available.